**Q: How long does a fallback credit token last? A person on our team approves each model switch by hand, and that can take ten minutes or so.**

Five minutes, so a ten-minute approval is too slow. The token comes from fallback credit, a Claude Platform beta (header `fallback-credit-2026-07-01`) that lets you retry a refused request on a fallback model with its cached tokens billed at the cache read price. Once 5 minutes have passed, the token expires and the retry pays the cache write price for those tokens. A retry served at the normal price is never credited afterward. To keep the saving, arrange the flow so that the retry is sent within 5 minutes.